In best-of-N verification, the same prompt is sent to Claude multiple times and the resulting outputs are compared. Points on which they differ could indicate hallucinations, which are statements that are factually incorrect or inconsistent with the given context. A mismatch is a possible sign and not proof. This advanced technique does not eliminate hallucinations, so information behind a high-stakes decision should always be validated.